**Listing the hosts that receive a vault credential's secret**

The destination hosts of outbound requests that get an Anthropic vault credential's secret substituted into them are listed as strings in `allowed_hosts`. That list lives inside a nested attribute named `limited`. Beside `limited` is a second nested attribute, `unrestricted`, whose schema is empty. Both belong to `auth.environment_variable.networking` in `anthropic_beta_vault_credential`, the read-only vault credential lookup of the Anthropic Terraform provider, which is in public beta.

```
auth.environment_variable.networking.limited.allowed_hosts
auth.environment_variable.networking.unrestricted
```